The `thinking` parameter has one accepted type on Claude Fable 5.2 in the Messages API, and leaving the parameter out is equally valid:

```json
"thinking": {"type": "adaptive"}
```

Two other forms return a 400 error: `{"type": "enabled"}` combined with `budget_tokens`, and `{"type": "disabled"}`. Claude Fable 5.2 always runs with adaptive thinking, so thinking can't be switched off or given a token budget that way. The effort parameter sets how deeply the model thinks.